**Worked example: breaking down Claude Tag usage in Slack**

An admin at a Claude Enterprise organization wants to see why Claude Tag (Claude in Slack) ran, for whom, and in which channel. Her existing integration uses the legacy `GET /v1/organizations/analytics/usage_report` with a `read:analytics` API key; a new one would use `GET /v1/organizations/analytics/usage`.

Dimension fields stay null unless they are listed in `group_by[]`, so she asks for three:

```bash
curl -G https://api.anthropic.com/v1/organizations/analytics/usage_report \
    -H 'anthropic-version: 2026-10-21' \
    -H "Authorization: Bearer $ANTHROPIC_API_KEY" \
    -d 'starting_at=2026-09-01T00:00:00Z' \
    -d 'group_by[]=claude_tag_category' \
    -d 'group_by[]=claude_tag_user_id' \
    -d 'group_by[]=slack_channel_id'
```

The six dimensions she left out (`context_window`, `inference_geo`, `model`, `product`, `rbac_group_id` and `speed`) come back null on every row.

`claude_tag_category` is the spend category. `engaged` means that a person addressed Claude in a channel or thread, `proactive` that Claude responded without being addressed, `scheduled` that a scheduled routine ran, `monitoring` that Claude was watching a channel it was asked to monitor, and `dm` covers direct messages with Claude. The field is null for usage that is not Claude Tag, and new categories may be added over time.

`claude_tag_user_id` holds a Slack user ID like `U0123ABCDEF`, not a claude.ai user ID. Her `monitoring` rows show null here, as does `proactive` usage that Claude initiated, because neither is attributed to a single user. Her per-user rows can therefore sum to less than the Claude Tag total.

`slack_channel_id` names the originating channel. It is null outside Slack, for some Claude Tag usage with no recorded channel, and for usage recorded before channel attribution was enabled.

She cannot add teams to this request, because `claude_tag_user_id` cannot be combined with `group_by[]=rbac_group_id` or the `rbac_group_ids[]` filter.